# Worked example: from a minimal agent to a running session

A developer wants a coding assistant on `claude-opus-5-6` through the Managed Agents beta, using cURL. An environment, `env_abc123`, already exists. `HEADERS` is a Bash array with the JSON content type, `x-api-key`, `anthropic-version: 2026-10-21` and `anthropic-beta: managed-agents-2026-04-01`.

The smallest useful agent has a name, a model and the agent toolset. Because the job does not call for the web, the `configs` array disables `web_fetch` and `web_search`. Setting `enabled` to `true` on either is reserved for jobs whose description needs web access.

```bash
curl -X POST https://api.anthropic.com/v1/agents \
  "${HEADERS[@]}" \
  -d '{
    "name": "Coding Assistant",
    "model": "claude-opus-5-6",
    "tools": [
      {
        "type": "agent_toolset_20260401",
        "default_config": { "permission_policy": { "type": "auto" } },
        "configs": [
          { "name": "web_fetch", "enabled": false },
          { "name": "web_search", "enabled": false }
        ]
      }
    ]
  }'
# -> { "id": "agent_abc123", ... }
```

The returned ID feeds the session request:

```bash
curl -X POST https://api.anthropic.com/v1/sessions \
  "${HEADERS[@]}" \
  -d '{
    "agent": { "type": "agent", "id": "agent_abc123", "version": 1 },
    "environment_id": "env_abc123",
    "async_tools": { "type": "enabled" }
  }'
# -> { "id": "sesn_abc123", ... }
```

Here `agent` is an object that names version 1. The bare string `"agent": "agent_abc123"` is accepted as well. Should the developer later want a different `system` prompt, `model` or `tools` list for just one session, the `agent_with_overrides` form of the same field provides it.